Leaving an agent with no system prompt and no description is allowed in the Claude Managed Agents beta. The update passes `null` for them, which the Python SDK writes as `None`:

```python
client.beta.agents.update(
    agent.id,
    version=agent.version,
    system=None,
    description=None,
)
```

Sending a non-null value overwrites the stored text instead. Ruby code refers to the system prompt field as `system_`. Clearing does not extend to the two fields that each agent requires, `name` and `model`, which an update can only replace.